**Q: I thought Claude Code's vim mode had no bracket matching. Is `%` really unsupported?**

It is supported in Claude Code v2.1.301 or later, so an older version would explain your impression. In NORMAL mode of the vim editor mode, `%` jumps to the matching bracket for three kinds of pairs: `()`, `[]` and `{}`.

The cursor doesn't have to be on a bracket first. When it isn't, `%` starts from the next bracket on the current line and jumps to that bracket's partner. With `foo(bar)` in the prompt and the cursor on the `f`, the next bracket on the line is `(`, so pressing `%` takes you to the closing `)`.